# Read-only memory stores in a self-hosted sandbox

Claude Managed Agents lets a session attach memory stores, which the agent sees as directories of files under `/mnt/memory/`. On a self-hosted environment, a worker process that you run downloads each store into the sandbox and syncs the agent's changes back. The feature is in beta on every model, is offered through Managed Agents on the Claude API, and needs the beta header `managed-agents-2026-04-01`.

Attaching a store with `access: "read_only"` has two effects. The agent's `write` and `edit` tools refuse to change files inside that store's directory, and the worker never uploads anything from it. The second effect is the one that protects the store itself, because it holds regardless of how a local file came to be modified.

The local copy has weaker protection. A command run through `bash` can still alter a file in the directory, and so can a custom tool or an MCP server that you serve from the sandbox. Nothing blocks those changes on disk, although none of them ever arrives in the store.

An altered file therefore disagrees with the store for a while, and two events end the disagreement. If that particular memory gets a new version in the store, the worker's next sync replaces the file with the new version. Otherwise the file keeps its altered contents until the worker finishes with the session and removes the directory.

Suppose a read-only store named "User Preferences" sits at `/mnt/memory/user-preferences/` and a shell command rewrites one file there. The store still holds the original memory. The sandbox holds the rewritten text until someone publishes a new version of that memory or the worker is done with the session.